**Design note: two separate authorizations in an MCP server that calls GitHub**

Consider a Model Context Protocol (MCP) server that reads a user's GitHub repositories. Two relationships need authorization, and proposal SEP-1036 (2025-07-22) assigns them to different mechanisms. SEP-1036 is Final and is a historical record, so the current MCP specification and changelog decide the binding requirements.

| Relationship | Mechanism |
| - | - |
| MCP client to MCP server | MCP authorization |
| MCP server to GitHub, on the user's behalf | URL mode elicitation |

**Why MCP authorization is not enough.** Its scope ends at the MCP server: it covers client-to-server authorization and not server-to-third-party authorization.

**Rejected option: token passthrough.** The MCP Security Best Practices explicitly forbid it, so the server needs a secure way to run an external OAuth flow.

**Chosen option: URL mode elicitation.** Elicitation is how a server obtains input from the user, and its `url` mode sends the user to an external URL in a browser, outside the MCP client. Here the server directs the user to GitHub's OAuth authorization page.

**Boundary to preserve.** URL elicitation is fundamentally different from MCP authorization and does not replace it. It never grants the client access to the MCP server. It is for moments when the server itself needs sensitive information or third-party authorization on behalf of the user.

**Effect on the client.** The client's bearer token is the same before and after the GitHub flow. All that falls to the client is explaining to the user the elicitation URL that the server is asking them to visit.